A construction firm disputed an invoice, agreed with the subcontractor on a lower figure, and paid it in full satisfaction. Now the subcontractor is suing for the balance, and the firm's counsel wants to frame a defense. The relevant entry is accord and satisfaction in the element templates of the claim-chart skill, in the litigation-legal plugin of Anthropic's claude-for-legal repository. The template bases it on UCC § 3-311 for negotiable instruments and on common law otherwise. Four baseline elements follow: a bona fide dispute over an unliquidated or disputed claim, an agreement to settle the dispute, tender of performance in full satisfaction, and acceptance of the tender. Counsel first determines which basis applies to the payment, then matches correspondence and payment records to each element, confirming the list against the controlling pattern jury instruction or statute.